The head of infrastructure at an online retailer accepts that an AI can diagnose an outage, but she wants to know what it can contribute to the repair. Sachin Malhotra's August 18, 2026 article says the answer to whether Claude should fix incidents will vary from team to team, and then describes the practice of Anthropic's CI team. Apart from feature-flag rollouts, Claude Tag helps in three ways. It lets the team know if they need to drain or cordon off certain sections of the Kubernetes cluster. It gives instructions for scaling up infrastructure during demand surges, which Malhotra called rare but very helpful. Most frequently, it provides a fix as a pull request (PR), which the on-call engineer reviews, merges and then deploys.